**Q: New to this. Do I have to hand out permissions one at a time for Claude on Google Cloud, or are there ready-made bundles?**

Ready-made bundles exist. Claude Models on Google Cloud (Anthropic managed) has three predefined IAM roles, each a bundle of permissions from the `claude.googleapis.com` service:

- `roles/claude.viewer`, displayed as Claude Viewer
- `roles/claude.user`, displayed as Claude User
- `roles/claude.admin`, displayed as Claude Admin

The roles nest in that order. Claude Viewer has the read-only `get` and `list` permissions on workspace resources. Claude User includes everything in Claude Viewer and adds the remaining workspace resource permissions. Claude Admin includes everything in Claude User and adds permissions checked on your Anthropic organization. Someone with `roles/claude.user` therefore gains nothing from also being granted `roles/claude.viewer`.